The Benchling allotropy library (Benchling-Open-Source/allotropy on GitHub) is where the instrument-to-ASM mappings in the instrument-data-to-allotrope skill's field classification guide are derived from. ASM is the Allotrope Simple Model, and the skill is part of the Bio-Research plugin. The guide notes that for authoritative mappings, readers should consult the parser source code for their specific instrument. It credits its Vi-CELL BLU cell counter mapping to this file:

```
allotropy/parsers/beckman_vi_cell_blu/vi_cell_blu_structure.py
```